Stop reasons tell Messages API code why a response ended, and code migrating from Claude Opus 4.1 or earlier to Claude Fable 5.2 must handle two in particular: `refusal` and `model_context_window_exceeded`. A second check applies to tool handlers. Where code matches a tool call's string parameters exactly, it has to allow for trailing newlines in those values.